Routing events by the text before the dot works for persisted events in Claude Managed Agents (beta), because their type strings pair a domain with an action: `{domain}.{action}`. A router would have branches such as `user`, `agent` and `session`. If dynamic workflows are turned on for the session's agent, it also needs a `workflow_run` branch, since those events show up on the session's stream. Stream-only event deltas are the exception to the pattern and need their own handling.